On the Monday after a hackathon, a team wonders whether the sample PDFs they sent to Claude for their trail-map prototype have been cleared away by themselves. They never set any lifetime on them.

Those files are still there. In Claude Platform's Files API, expiry is optional. A file uploaded without the `expires_in_seconds` parameter persists until someone deletes it, while a file uploaded with that parameter persists until it is deleted or expires.

For the leftovers, the fix is an explicit delete, which is free. In the TypeScript SDK (0.119.0 or later):

```typescript
await client.files.delete("file_011CNha8iCJcU1wXNR6q4V8w");
```

At the next hackathon, the team can pass `expires_in_seconds` on each upload. The value cannot be changed later, a message that references an expired file fails, and expiry is not a guaranteed-deletion control. The Files API is unavailable on Amazon Bedrock and Google Vertex AI.